The Newfront benefit assistant, a Claude-powered tool that answers employees' benefits questions, handles hundreds of thousands of inquiries annually, according to Anthropic's case study on the insurance platform Newfront. Because the assistant takes on routine questions that would otherwise go to HR staff, the case study says HR teams recover a full month of productivity each year.